**Warm-up fires at 8:00, the first user arrives at 8:20, and the reply is slow anyway**

*Our internal help desk bot sends Claude a cache-priming call every morning. What are we missing?*

The entry expired before anyone used it. On the Claude API, a pre-warm is a `max_tokens: 0` request that writes your prompt prefix to the prompt cache without generating output, and that entry follows the usual time-to-live (TTL). The default cache lasts 5 minutes, so a 20-minute wait outlives it.

Two fixes work for gaps longer than the TTL: repeat the pre-warm at least every 5 minutes, or switch to the 1-hour TTL with `ttl: "1h"` and re-warm less often. Once real requests arrive more often than every 5 minutes, they keep the cache warm themselves, and a timer only adds extra calls.